**Where Claude's knowledge of a Slack channel's history comes from**

A decision that a channel reached during earlier work may already be known to Claude even though nobody asked it to remember, because Claude writes down such facts unprompted while working. A formatting rule may be known because someone stated it directly: "remember for this channel: reports go out as tables". Older context is reachable too, since Claude can read the channel's earlier sessions on request. Explicit instructions, self-saved facts and past sessions are the three routes by which Claude Tag memory grows.